# Questions and answers: champions in a Claude for nonprofits rollout

**What is a champion?**
A champion is a team member who uses Claude early and gives feedback on the pilot. Champions are recruited during Activation, the second of four rollout phases, which focuses on first users and early wins.

**How many should an admin recruit?**
The recommendation is 3–5. In the same phase, the admin creates shared projects and uploads Claude documentation.

**Can Claude help design the pilot?**
Yes. An admin can ask Claude to facilitate planning with a prompt such as this one, changing the team name as needed:

```
Help me design a 30-day pilot plan for introducing Claude to our fundraising team. Include milestones, success metrics, and potential challenges.
```

**How does expertise grow beyond the pilot group?**
In Expansion, the fourth phase, which covers advanced use cases and impact, the organization runs its own train the trainer programs. The Claude train the trainer program, a self-paced course, supports that work. Admins also look for new functions in the organization that are interested in taking up Claude.

**Why invest in champions rather than leave support to one administrator?**
Adoption is sustainable when expertise is built in-house. As AI stops being optional and becomes part of role expectations, trained champions serve as a peer support network, and that network scales the organization's impact.